A junior data engineer is documenting a report about fund costs. She knows in everyday terms which figure she means, but she does not know what Morningstar officially calls that field, and she does not want to guess at the label.

The `datapoint-finder` skill in the Morningstar plugin for Claude handles this problem. It finds official Morningstar datapoint names, and it does so using topic-organized buckets, meaning that the names are grouped by subject. The skill is meant for requests in which a user asks to find, browse or name a datapoint.

With the plugin added to Claude, the engineer can phrase her question the way the plugin's listing does in its own example: "what's the datapoint for expense ratio". If she is unsure which field she needs, asking to browse datapoints also falls within the skill's purpose.